On the first Monday of each month, the owner of a mobile language-learning app sits down to look over how the product is performing in numbers. She already uses Claude's Product Management plugin for writing specs and wants to know whether it also has something for this recurring check.

It does. The Product Management plugin, listed in the claude.com marketplace, includes the command `/metrics-review`, which reviews product metrics. Tracking product metrics is one of the six areas its listing places in the product management workflow, so the monthly look at the numbers belongs to the same plugin she uses for `/write-spec`. The listing also names analytics among the kinds of tools to connect via MCP, the Model Context Protocol, for the richest experience with the plugin.